Reviewing incoming issues and preparing weekly updates are two examples of recurring workflows that a software team can automate in order to cut down on routine coordination. The product that offers this, according to its Claude Marketplace listing, is Linear, a product development system in which engineering, product, and design teams plan and build software together.